**`continue_conversation=True` versus `resume` when recovering**

`continue_conversation=True` resumes the most recent session in the working directory. In the Python Claude Agent SDK it is a way to recover from `CLIJSONDecodeError` (a message longer than `max_buffer_size`) for an app that runs one conversation at a time and didn't keep the session ID. An app that serves several users follows a different rule: it keeps each user's session ID and sets `resume` to it, and it starts a new session for a user whose ID it didn't keep. Either way, the new run uses a larger `max_buffer_size`.